# Troubleshooting: display modes for MCP Apps in Claude

These entries cover views (rendered instances of an MCP App's UI) in Claude on the web and in Claude Desktop. Display mode `inline` is the conversation, and `fullscreen` is the side panel or full screen. The side panel isn't available in every organization or conversation.

**The view stopped starting after a change to its modes.** Check `availableDisplayModes` in the second argument of the `App` constructor. When the list contains a value that the MCP Apps SDK doesn't define, `sidebar` for example, the view doesn't start.

**No expand button appears above the view.** The list is either empty or missing `fullscreen`. In those cases Claude omits the button and also doesn't automatically move the view out of the conversation. Add `fullscreen`, or remove the list entirely, which Claude reads as support for both modes.

**`app.requestDisplayMode({ mode: "fullscreen" })` doesn't move the view.** Claude refuses this request unless there was a recent click or key press in the view. Make the call directly inside a click or key handler, such as on a button. A granted request opens the side panel, or full screen where the panel can't open and Claude offers that mode.

**`preferredDisplayMode` is `fullscreen`, but the view isn't full screen.** This server-side field in `_meta.ui`, an extension outside the MCP Apps specification, asks for the side panel and doesn't open full screen. Claude tries the move once, after the view has started and the tool call has returned without an error.

**The view restarted behind a card.** Declaring `fullscreen` without `inline` puts a card in the conversation. The view can stop running behind it, such as before the user has seen it or after it requests `inline`. It then reloads from the app's HTML.